**What `build-report-lite.mjs` produces**

`build-report-lite.mjs` is the lite report builder in the claude-api skill's eval hill-climbing workflow (`/claude-api hillclimb`), used when the full viewer `build-report.mjs` is not on disk. Its output is a summary table followed by per-case rows. Each row shows the primary metric for that eval case in each round and links to the trace files, which record the conversation turns of a run.